**Default contents of `thinking` blocks on Claude Opus 5.6**

`thinking` blocks returned by Claude Opus 5.6 through the Messages API are empty by default. Two things are hidden as a result. One is the model's reasoning. The other is its progress updates, meaning any text between tool calls that runs longer than a sentence or two. Text between tool calls that is shorter than that still arrives in `text` blocks.